A dependency that nobody has been able to classify should halt a decision to ship rather than pass unnoticed. For that reason, a package whose license can't be identified is labeled "needs review" instead of being assumed permissive. This rule belongs to `/oss-review`, the open source license compliance skill in the ip-legal plugin of Anthropic's claude-for-legal repository, which also holds that over-flagging is reversible because the attorney narrows the list in review.